**Commented out, but still alive**

After moving a monthly usage report to a fresh secret, a developer at an insurance brokerage commented the old value out of the job's config file and closed the ticket. The company manages its organization in Claude Enterprise, and the value is an Enterprise Admin API key, the credential that a program uses to manage or report on such an organization.

Editing the config file only stops that one job from sending the key. An Enterprise Admin API key doesn't expire, so retiring it means deleting it. Once the report's calls succeed with the new key, sign in to claude.ai and open **Organization settings**, then **API**. This is the API settings page, at https://claude.ai/admin-settings/api-access. Delete the retired key there.